Maren runs IT for a language school and wants a nightly script that manages the school's own Zoom account, with nobody signing in. Her colleague wants a lobby television, which has no browser, to connect to Zoom too. They wonder whether one sign-in method covers both jobs.

It does not. The zoom-oauth skill in the partner-built Zoom plugin (GitHub repository anthropics/knowledge-work-plugins) lists four Zoom OAuth flows, each for its own kind of app. Server-to-Server (S2S) OAuth is for backend automation on your own account, so it fits Maren's script. Device Flow is for devices without browsers, so it fits the television. User OAuth is for SaaS apps that users authorize, and the Chatbot flow is for Team Chat bots only. The skill says to start with its `concepts/oauth-flows.md` document to choose, and states that it is based on Zoom OAuth API v2 (2024+).